The manager of a small gym chain is choosing a tool for building a members' app. He expects to keep using it for years, so he asks whether it will pick up newer AI models and whether its maker might change direction.

Vibecode, the platform for building apps from a phone through conversation with Claude, has stated intentions on both points. According to Anthropic's case study, as Anthropic releases new models, Vibecode plans to integrate them immediately. The company also expects Claude to remain at the core of its product, and it expects to use Claude to create customized subagents and skills.

These statements are a plan and an expectation held by Vibecode, so the manager should read them as the company's stated direction when the case study was written.